**The provider check `env | grep -E 'CLAUDE_CODE_USE_(BEDROCK|VERTEX)'`**

This command, which you ask Claude to run inside a session of a Claude Code self-hosted environment (public beta, Team and Enterprise plans), reports whether the Amazon Bedrock or Google Cloud Agent Platform variable reached that session.

```bash
env | grep -E 'CLAUDE_CODE_USE_(BEDROCK|VERTEX)'
```

A line setting `CLAUDE_CODE_USE_BEDROCK` or `CLAUDE_CODE_USE_VERTEX` to `1` describes configuration only. It says nothing about traffic. Proof that model requests arrive in your AWS or Google Cloud account comes from that account's own metrics or request logs.